Meko, the shared-context plugin in the Claude marketplace, saves AI conversations and pulls facts out of them. Those facts go into a memory that can be searched. The reason Meko's listing gives is that work done in an earlier session then does not have to be reprocessed from all the individual pieces of data that it originally came from.